Running several investigation strategies side by side and then comparing what each produced was an experiment under way at Anthropic when it published its article on threat detection with Claude Code. The idea follows from Anthropic's observation that different paths through the same alert can yield different findings. The Detection Platform Engineering team was trying it with CLUE, the Claude-powered platform whose full name is Claude Looks Up Evidence.